`SIGTERM`, `SIGINT`, and `SIGHUP` each shut down Claude Code's self-hosted Agent Proxy. On any of the three, the proxy lets requests in flight finish for up to 15 seconds, and it exits within about 25 seconds. A request hook, added through `SELF_HOSTED_AGENT_PROXY_HOOKS_DIR`, can lengthen the wait. With a hook installed, the proxy instead waits up to the hook's timeout plus 5 seconds, but only when that total is longer.